A method in the Anthropic SDK for Rust takes one argument, its params, so that an optional parameter can be added later. The argument is normally `impl IntoParams<Params>`, and the method does not clone params it only reads. One whose body is not JSON, such as an upload, takes `Params` or `impl Into<Params>`. A public type is `Debug`, and `Clone`, `Send` and `Sync` where it can be, and a future that a method returns is `Send`. Types from another crate enter the public API only on purpose, because they tie the SDK's major version to theirs.